**Template: deny lists for closing write routes, one resource at a time**

Use these lists when writing an AWS IAM deny for Claude Platform on AWS. Each one names the actions that together cover every write route under a path.

**`/v1/environments` (five actions)**

```text
aws-external-anthropic:CreateEnvironment
aws-external-anthropic:UpdateEnvironment
aws-external-anthropic:ArchiveEnvironment
aws-external-anthropic:DeleteEnvironment
aws-external-anthropic:ProcessEnvironmentWork
```

Keep the archive line even if another statement denies `aws-external-anthropic:Delete*`, because that pattern does not block `ArchiveEnvironment`. The last line covers the routes that process work items.

**`/v1/vaults` (four actions)**

```text
aws-external-anthropic:CreateVault
aws-external-anthropic:UpdateVault
aws-external-anthropic:ArchiveVault
aws-external-anthropic:DeleteVault
```

`UpdateVault` is the line that protects credentials. Creating, deleting and archiving a credential all map to it, so those operations survive a deny on `Create*`, `Delete*` or `Archive*`.

**`/v1/webhooks` (four actions)**

```text
aws-external-anthropic:CreateWebhook
aws-external-anthropic:UpdateWebhook
aws-external-anthropic:DeleteWebhook
aws-external-anthropic:RotateWebhookSecret
```

Without the fourth line, a principal that is otherwise allowed the action can still regenerate a webhook's signing secret.

**`/v1/memory_stores` (four actions)**

```text
aws-external-anthropic:CreateMemoryStore
aws-external-anthropic:UpdateMemoryStore
aws-external-anthropic:ArchiveMemoryStore
aws-external-anthropic:DeleteMemoryStore
```

This list has a limit that lies outside the path. With all four denied, a principal allowed `CreateSession` can still attach a memory store to a session. The attachment defaults to `read_write` access, and the agent in that session can write to the store.